**Two conditions for per-request URL selection on Google Cloud**

Per-request selection between the workspace base URL and the `claudeOrganization` base URL, which has no workspace segment, depends on two things. You need the latest version of the beta SDK client for Claude Models on Google Cloud (Anthropic managed), and you must leave the base URL unset so it is derived from project, location and workspace ID. Setting your own value happens through `ANTHROPIC_GOOGLE_CLOUD_BASE_URL`, or through `--google-cloud-base-url` in the `ant` CLI.